The cURL request format of Claude Models on Google Cloud (Google managed) departs from the Messages API in two main ways. First, the body carries no `model` field, since the Agent Platform endpoint URL names the model. Second, `anthropic_version` travels inside the body and not as a header. Everything else is nearly identical, so a body can look like this:

```json
{
  "anthropic_version": "vertex-2023-10-16",
  "max_tokens": 1024,
  "messages": [{"role": "user", "content": "Hey Claude!"}]
}
```